**Someone on our team deleted the OAuth secret in Google Cloud and now Claude Desktop logs `invalid_client` for our Google server. How do we recover?**

Three steps fix it for Claude Desktop on third-party inference:

1. In the Google Cloud Console, open **APIs & Services → Credentials** and add a new secret to the OAuth client named in the entry's **Client ID**.
2. Put that value in **Client secret** in the Google MCP server's entry.
3. Have users sign in to the server again on the **Plugins** page in Claude Desktop.

Tell users about the third step, since they need to do it themselves. The same procedure applies when `invalid_client` appears because the stored secret belongs to a different client than the one in **Client ID**.